**Does Claude Tag data expire after some default number of days? I figured old notes would age out by themselves.**

For most of it, no clock is running. Anthropic keeps four kinds of Claude Tag data until a deleting action in Slack or in your Claude admin settings removes them: routines (scheduled and run-once tasks) that haven't ended, memory (the notes Claude saves), scopes (workspace and channel settings), and account links between Slack and Claude accounts.

Session transcripts, the records of each thread's, channel's, or direct message's work, are kept on the same terms with one exception: a retention period can delete them. Without such a period, a transcript also stays until an action deletes it.